A script sits half-written on a recruiter-tools developer's laptop. Its job is to rewrite the model name in every candidate-summary agent before the company moves its self-hosted Claude Managed Agents server off the Claude API and onto a cloud provider.

The script can be deleted. Agents name models by Claude API ID, for example `claude-opus-5-6`, and the server translates that ID for whichever provider `inference.provider` selects. An agent definition works unchanged under any provider that serves the model it names.

Two checks still belong on the migration list. Some tools and agent settings depend on the provider, so the developer reviews feature support by inference provider before choosing one. And if an agent names a model that is newer than the server's release, that model might need to be added to the server's settings.